# The Primary Owner under SCIM directory sync

SCIM directory sync adds and removes members of a Claude organization automatically, following assignments in the organization's Identity Provider (IdP). Among Claude plans it is offered on Enterprise and not on Team. Each sync reconciles the member list with the IdP, and group mappings, when enabled, tie IdP groups to roles.

One account stands outside this reconciliation: the Primary Owner, a role held by a single person. When that account is absent from the IdP directory, or belongs to no group mapped to a role, the sync passes over it. Its membership and its role both survive.

Similar role names do not share the protection. A member with the Owner or Admin role is reconciled like anyone else. Such a member has to be in a group mapped to a role, and one who isn't will be removed when SCIM group mappings are enabled.

SCIM also cannot hand out the Primary Owner role. No group mapping assigns it, and the only way to move it is a manual transfer from Organization settings > Members. For that reason the intended Primary Owner should be in place before SCIM is turned on.

The exemption concerns provisioning, not sign-in. Single sign-on (SSO) enforcement is applied by email domain. A Primary Owner whose address belongs to an enforced domain must authenticate through SSO, even though SCIM leaves the account untouched.